Before retiring an old add-on, a platform lead at a game studio wants to know how it has been passed around in the organization. So far he has been asking in chat and collecting partial answers.

He can read the plugin's shares with the Anthropic Rust SDK. The beta resource `client.beta().organization().plugins().shares()` has exactly one method, `list(ShareListParams)`. It calls `GET /v1/organizations/plugins/{plugin_id}/shares`, so the result belongs to the one plugin named in the path, and awaiting it returns `Page<BetaPluginShare>`. Because `list` is the only method, this resource offers no call to create, update or delete a share, and his script can use it for reading only.

```rust
// params: ShareListParams
// returns Page<BetaPluginShare>
client.beta().organization().plugins().shares().list(params).await
```